The chess-analysis component is one of the two parts of the Chess Analysis plugin in the Claude marketplace. Its description says to use it when someone wants a finished chess game reviewed or analyzed. The game record can arrive in three forms: a PGN, a pasted list of moves or a score sheet. It also applies when a person asks where they went wrong, why they lost or which moves were blunders.